**How modernization work gets started at each maturity level**

Chapter 07 of Anthropic's code modernization playbook, titled "Getting started with code modernization," offers an example maturity model for organizations that are updating legacy software. It has four levels, which in ascending order are Ad hoc, Planned, Systematic and Optimized. One way to read the model is to ask what sets work in motion at each level and who carries it out.

At the Ad hoc level, the trigger is outside pressure. A legacy system gets attention only when it fails, when its programmers retire or when a regulatory deadline arrives. Teams then scramble to decode undocumented code and to patch 30-year-old systems.

The Planned level replaces emergencies with a calendar. Annual projects, each with a budget and a timeline, target specific systems. The playbook notes two weaknesses here: the choice of systems reflects politics over business value, and efforts remain siloed, so each project reinvents the wheel.

Once an organization is Systematic, the work belongs to dedicated teams that follow standardized processes with clear metrics. Living inventories track technical debt scores and modernization readiness, while AI tools analyze legacy code continuously, documenting business rules and suggesting refactoring.

The initiative passes to AI agents at the Optimized level. They proactively scan systems and generate modernization proposals that include ROI (return on investment) analysis. In the playbook's description of this level, which names no particular model version, Claude reads legacy code, understands its intent and automatically creates cloud-native microservices with full test coverage.